A documentary editor has settled which parts of her project she will give to AI. Her remaining worry is whether she is going about it responsibly, and so far her only test has been a vague gut feeling late at night.

Claude Academy's AI Fluency for Creative Work course gives her something more structured in its Delegation and Diligence lesson. Diligence, as taught there, consists of three checks: Creation Diligence, Transparency Diligence and Deployment Diligence. Their purpose is to help you delegate to AI responsibly. They accompany Delegation, the process in which Problem Awareness, Platform Awareness and Task Delegation lead to an assignment of work. The editor would work through all three checks for her film. The lesson also suggests noticing which check she wanted to skip and asking what that tells her.